Two sales analysts are trying to log in to Claude from Excel with their Claude accounts. One sees a message that the browser couldn't be verified. The other gets an approval page that never finishes loading. Both symptoms match blocked domains in the Anthropic API (1P) configuration of the Claude for M365 add-in, where the `claude.ai` sign-in and approval pages open in the user's web browser.

The first analyst's message can appear when `hcaptcha.com` and `*.hcaptcha.com` are blocked, since those domains provide the hCaptcha browser check on these pages. The second analyst's stalled page fits a block on `assets-proxy.anthropic.com`, which delivers the scripts and stylesheets; without it, the approval page can't finish loading and the sign-in can't be approved. Their IT team should allow all three entries, which are always required in 1P.